`anthropic_beta_bedrock_agent`, `anthropic_beta_bedrock_memory_store`, and `anthropic_beta_bedrock_memory` are the resources that the Anthropic Terraform provider offers on Claude Managed Agents on Amazon Bedrock. They cover an agent, a memory store, and a memory, and their data sources are usable there too. As `beta_` types, they call a beta API. On this platform, the `workspace_id` argument in the provider block names an Amazon Bedrock project.